**Why a raw Zoom frame is 1.5 bytes per pixel**

Working out how many bytes one raw frame from the Zoom Windows Meeting SDK needs means multiplying `width * height * 1.5`. The factor comes from adding three parts: a brightness plane of `width * height` bytes, plus two color planes of `(width / 2) * (height / 2)` bytes each, which equals `width * height / 4`. In memory the brightness plane (Y) comes first, followed by U and then V. That layout defines the YUV420 format, also written I420.